For a bird-sighting app, Claude Haiku 4.5 cleans up thousands of volunteer reports. Tricky batches go wrong without a good plan, so the developer wants to trial several top-tier models as occasional guides and needs a candidate list that won't be rejected.

The beta advisor tool fits: Claude Haiku 4.5 stays the executor (the request's top-level `model`) and the advisor goes in the `model` field of the `advisor_20260301` tool. Among Mythos, Fable and Opus models, Claude Haiku 4.5 accepts:

- Mythos: `claude-mythos-5-2`, `claude-mythos-5-1`, `claude-mythos-5`
- Fable: `claude-fable-5-2`, `claude-fable-5-1`, `claude-fable-5`
- Opus: `claude-opus-5-6`, `claude-opus-5-5`, `claude-opus-5`, `claude-opus-4-8`, `claude-opus-4-7`, `claude-opus-4-6`

An invalid pair returns a `400 invalid_request_error`. Covered Models such as Claude Opus 5.6 require 30-day data retention unless the organization qualifies for zero data retention with them, and Claude Platform on AWS lists no Mythos models for the advisor.